When a chat with Claude needs to become a document that other people can read, the conversation can be converted into a formatted doc that uses collapsible sections, checklists and tables. The user then passes it along by link or asks people to leave comments through an invitation. The plugin offering this conversion, according to its listing in the Claude marketplace, is Jetpost.